**Writing the first words of Claude's reply on Claude Sonnet 5.5**

A developer who uses extended thinking with Claude Sonnet 5.5 on the Claude API cannot start the assistant's reply and have the model finish it. Adaptive thinking, where the model chooses how much to reason, applies on this model by default, so leaving out the `thinking` argument still means that thinking is in use. The incompatible technique is called pre-filling the assistant response.